Dropping the AWS sign-in step from a Claude Security scan on Amazon Bedrock is possible with a Bedrock API key, provided the key has an expiry. The workflow then sets the `aws_region` input on the Claude Security plugin's GitHub Action and stores the key as a secret. Under `env:`, that secret supplies the value of `AWS_BEARER_TOKEN_BEDROCK`.